When a Claude Messages API request that once worked with a given `file_id` begins to fail, one possible cause is that the file's expiry time has passed. Messages that point to expired files fail. The time to compare against is `expires_at`, returned with the upload, and it derives from the `expires_in_seconds` value given when the file was sent to the Files API.